**Q: We run big batch jobs every night. I assumed they'd keep working in an EFS workspace and land in our own bucket like the transcripts do. Is that right?**

That assumption fails in both possible cases. What happens to batches in a Claude Platform workspace with Enterprise Frontier Safeguards (EFS) on depends on whether your organization has Legacy Zero Data Retention (ZDR). With Legacy ZDR, the workspace refuses new batches, so the nightly jobs couldn't be submitted there. Without Legacy ZDR, that refusal doesn't apply, but Anthropic stores the prompts and responses of those batches outside your bucket. Find out which case your organization is in before you enable EFS on the workspace that runs the jobs.